Take a non-streaming message request with `MaxTokens = 1024`, sent to the Claude API from the Anthropic C# SDK. Since 1024 is under 20,000, the request doesn't get the usual default of 10 minutes. The SDK uses a shorter time limit in that range of `MaxTokens`, down to a floor of 30 seconds. A developer who prefers a chosen duration for every request from a client sets the `Timeout` option, in this case to 42 seconds:

```csharp
using System;
using Anthropic;

AnthropicClient client = new() { Timeout = TimeSpan.FromSeconds(42) };
```